Four steps take a business process from how it runs today to a measured improvement: first map the current state, then identify the waste in it, next design the future state, and finally measure the impact. This sequence is the Analysis Framework of `process-optimization`, a skill that Anthropic ships in the Operations plugin of its anthropics/knowledge-work-plugins repository on GitHub.